Users can keep talking while a slow job is underway. Say Claude reported that the tests have started and ended its turn, and a minute later the user asks an unrelated question. With no test result ready yet, the application passes the question along like any other user message. The test call isn't ended by that, and its outcome still goes to Claude when the run finishes. On the Claude Messages API, the feature behind this is async tools, where a `tool_result` with `status: "running"` marks a call as unfinished.